A workload that gets its identity from Idira Secure Workload Access (SWA) needs a Claude API federation rule whose issuer carries the SWA issuer URL, even when the workload is a Kubernetes pod. The cluster's own issuer URL is the wrong value there. This mix-up is the first thing to rule out, ahead of key rotation and caching, when a Workload Identity Federation exchange fails with a `401` `authentication_error` and the Claude Console's Authentication events tab reports `jwt_kid_not_in_jwks`.